To give many Claude Enterprise members a spend limit without configuring each person, size one number to what a typical member of a group uses and let group membership assign it. Each member inherits that number as their own limit. The group doesn't share it as a pool, and a bigger headcount doesn't necessarily call for a bigger number. This scale mechanism is the group cap.